**Users keep forgetting to pick the large-window entry**

At a translation bureau, the administrator of Claude Desktop on third-party (3P) keeps reminding staff to choose the picker entry marked **1M context window** before they load long manuscripts. The gateway serves `acme-claude-large` with a 1M window, and it isn't an alias for a Claude model with a native 1M window.

The entry currently sets only `supports1m`. With that field alone, only sessions that a user starts on the **1M context window** entry get the larger window. Adding `prefer1m` removes the need for reminders:

```json
{
  "inferenceModels": [
    {
      "name": "acme-claude-large",
      "supports1m": true,
      "prefer1m": true
    }
  ]
}
```

After users relaunch Claude Desktop, new chats, tasks, and Code sessions on the model request the 1M context window from the provider. These fields belong only on a model that accepts 1M-token requests.